**Q: I assumed I'd have to copy Claude's law firm spend analysis out of the chat and reformat it myself. Is there a way to get proper Office files?**

There is no need to reformat by hand. When you run an outside counsel review in Claude Cowork, add the Microsoft 365 connector. With it, the variance table, which lists each matter drifting against its budget, lands as Excel. The talking points for the relationship-partner conversation land as Word. Both come out ready for the partner conversation. Microsoft 365 is one of three suggested connectors for this workflow, alongside iManage and NetDocuments, which supply the billing and matter data.